A financing due diligence review, a regulatory inquiry or an M&A data room can each put board minutes under scrutiny, so the minutes have to be accurate, complete and formatted to withstand it. Treating them as a legal record in this way, while shifting the user's effort away from formatting and re-typing and toward reviewing and correcting, is the stated purpose of the board-minutes skill in the corporate-legal plugin of Anthropic's claude-for-legal repository.